**Q: I'm a law student using the legal-clinic plugin from Anthropic's claude-for-legal repo. I just drafted and mailed a letter with `/client-letter`. Does that letter belong in the communications log?**

Yes. `/client-comms-log`, the plugin's skill for keeping a per-case record of client contacts, has integration guidance for this situation: after a letter has been generated with `/client-letter` and sent, offer to log it as an outgoing communication. In the log's terms, the direction is `out` (clinic to client) and the medium is `letter`. The step is an offer rather than a silent write, and it comes after sending, not at drafting. As with any new entry, the skill shows you the formatted text and asks for confirmation before writing it to the case's log.